A workflow that pushes its own lockfile commit to `main` faces two questions. Will the commit launch the workflow again, and will a run waiting in the queue see it? For a GitHub Actions job running `ant apply`, the `ant` CLI command that tracks Claude API resources in `claude-lock.json`, each has its own setting. Re-triggering is prevented by `paths-ignore: [claude-lock.json]` under the `push` trigger. The queued run gets the newest lockfile because `actions/checkout@v5` is given `ref: main`, the branch tip.